The editor of a comic-book series wants to correct a character's backstory that the continuity agent saved wrongly. Since the agent's tools run on the publisher's own machines, the developer starts sketching an admin page for browsing and versioning the note files on local disk.

No such page is needed. For a self-hosted Claude Managed Agents session, the files under `/mnt/memory/` are only a working copy that the SDK worker (`EnvironmentWorker` in Python, TypeScript or Go) downloads, syncs and removes when the session ends. The authoritative memory store is the one on Anthropic's side.

Memory versions, redaction, and viewing or editing in the Console all behave as they do for cloud sessions, so the editor can fix the backstory in the Console. A running session gets remote changes at a later sync. Claude Platform on AWS and Claude Models on Google Cloud (Anthropic managed) don't support self-hosted memory stores.